# Following One Request Through Tier Assignment on the Claude Messages API

Suppose an organization holds a Priority Tier commitment for Claude Opus 4.8. Priority Tier, part of the legacy service tiers feature, is committed per-minute capacity whose requests are served ahead of other traffic. The organization sends this call with the Python SDK:

```python
client = anthropic.Anthropic()

message = client.messages.create(
    model="claude-opus-4-8",
    max_tokens=1024,
    messages=[{"role": "user", "content": "Hello, Claude!"}],
    service_tier="auto",
)
print(message.usage.service_tier)
```

**What the caller permits.** The `service_tier` parameter takes one of two values, `"auto"` or `"standard_only"`. This call passes `"auto"`, which is also what applies when the parameter is left out. It allows Priority Tier capacity when that is available and the organization's other capacity when it isn't.

**Whether capacity suffices.** Anthropic makes the assignment for each request it handles, looking at whether the organization has enough Priority Tier input tokens per minute and output tokens per minute. Without sufficient capacity, the request carries on at standard tier.

**How the input is counted.** Cached input is weighted. Reading a token from the prompt cache costs 0.1 tokens of capacity. Writing one costs 1.25 tokens under a 5-minute TTL (time to live), or 2.00 tokens under a 1-hour TTL.

**Whether the rate limits allow it.** A request assigned to Priority Tier is charged to two budgets, the Priority Tier capacity and the regular rate limits. If serving it would go over the rate limits, it is declined despite the assignment.

**What came back.** The final line prints the tier that was assigned. A value of `priority` confirms that Priority Tier handled the call.